Freeing space without destroying the work of sessions still in use calls for a cleanup that selects volumes by session state. On a Docker Compose install of self-hosted Claude Managed Agents, pruning volumes is unsafe, because live sessions' files can be deleted along the way. While the disk is low but not full, copy out what you need and permanently remove the volumes of archived sessions and sessions past the idle limit with `docker compose exec sandbox cma-clean-workspaces now`.